**How do I rename a Claude API user profile?**

*One of our customers changed their company name and I'd like the profile to match. Is there a length cap, and do I need to include the name on every later update so it sticks?*

Send `name` in the body of the beta Update User Profile request, `POST /v1/user_profiles/{user_profile_id}`. When the parameter is present, it replaces the stored name.

```json
{
  "name": "Example User"
}
```

Its type is an optional string or null. A string must be between 1 and 255 characters long, so an empty string falls below the minimum length. You don't need to repeat it afterwards, because omitting `name` from a later update leaves the stored name unchanged.